**What the advisor nudge costs**

The advisor nudge is a user message that prompts an executor model to consult a stronger advisor model via Claude's advisor tool (beta). Its price is a higher call rate, and some of the extra calls land on trivially simple tasks that needed no consult. Sending the reminder at a later turn is one mitigation. Another is gating: if your application already computes a task-complexity signal, send the nudge only for tasks that the signal marks as warranting advice.